Every month Diego, an apprentice carpenter, pays a friend for a share of a rented workshop and asks another friend for half of a streaming bill. He keeps forgetting both, and he would like Claude to help put them on a schedule.

Versine, a plugin on the Claude marketplace for money between friends, names a payment that repeats every month among its uses. It has six scheduling tools, in two sets of three. For settle-ups there are `schedule_settle_up`, `list_scheduled_settle_ups` and `pause_scheduled_settle_up`. For requests there are `schedule_request`, `list_request_schedules` and `stop_request_schedule`. The names differ in one detail: the settle-up set has a pause tool, while the request set has a stop tool. Versine's listing says that every payment is approved by the user in the Versine app.